# Spot the mistake: five claims about Bedrock bearer tokens for Claude

A bearer token authenticates requests to Claude on Amazon Bedrock's `bedrock-runtime` endpoint without AWS credentials. Each claim below is wrong, and its correction follows.

**"In Python the token goes in `aws_session_token`."** That argument is for temporary AWS credentials. A bearer token belongs in `api_key`:

```python
from anthropic import AnthropicBedrock

client = AnthropicBedrock(api_key="your-bearer-token", aws_region="us-west-2")
```

**"TypeScript copies Python's argument names."** The `@anthropic-ai/bedrock-sdk` package uses camel case: `new AnthropicBedrock({ apiKey: "your-bearer-token", awsRegion: "us-west-2" })`.

**"C# calls the value an API key as well."** The property is `BearerToken`, on a credentials type in the `Anthropic.Bedrock` namespace:

```csharp
var client = new AnthropicBedrockClient(
    new AnthropicBedrockApiTokenCredentials
    {
        BearerToken = "your-bearer-token",
        Region = "us-west-2",
    }
);
```

**"Passing a token in Go involves only Anthropic's packages."** The token sits on a config struct from `github.com/aws/aws-sdk-go-v2/aws`:

```go
cfg := aws.Config{
	Region:                  "us-west-2",
	BearerAuthTokenProvider: bedrock.NewStaticBearerTokenProvider("your-bearer-token"),
}
client := anthropic.NewClient(bedrock.WithConfig(cfg))
```

**"The `ant` CLI wants the token in `ANTHROPIC_AUTH_TOKEN`."** That variable must stay unset, along with `ANTHROPIC_API_KEY`, an `ant` profile, Workload Identity Federation variables and settings for other cloud platforms, because they can route the request somewhere other than Bedrock. The CLI reads `AWS_BEARER_TOKEN_BEDROCK`:

```bash
AWS_BEARER_TOKEN_BEDROCK="your-bearer-token" \
  ANTHROPIC_BEDROCK_REGION=us-west-2 \
  ant messages create \
    --model us.anthropic.claude-opus-5-6 \
    --max-tokens 1024 \
    --message '{role: user, content: "Hello!"}'
```

Two conditions still apply to these clients. Claude Opus 5.6 is a Covered Model with a data retention requirement to meet before calling it. Models numbered 4.6 or lower don't support API version `2026-10-21` on Bedrock: the Python, TypeScript, C# and Go SDKs should be pinned to a version from before that default, and CLI calls need `anthropic_version` set to `bedrock-2023-05-31` in a request body on stdin.